Editor autocomplete shows a developer of a screenplay feedback tool an exported helper inside the Anthropic Go SDK. It appears in none of the SDK's documentation, but it would save twenty lines, and she reasons that anything exported is safe until the next major version.

That reasoning has a gap. The Anthropic Go SDK generally follows SemVer, the numbering convention in which breaking changes are tied to major versions, yet it names an exception. Library internals that are technically public, but neither intended nor documented for outside use, may change in a backward-incompatible way in a minor release. Being reachable from her code does not put the helper under the usual protection. The safer route is to write those twenty lines against documented pieces such as `client.Messages.New()` and the `option` package, or else to review each minor upgrade before adopting it.